A QA automation product chats with a tester about a bug, and only sometimes needs Claude to drive a browser or a desktop to reproduce it. The developer already adds custom tools mid-conversation by putting their full definitions in a system message, and wants to do the same for these.

That route is closed for these two tools. During the `inline-tools-2026-09-15` beta on the Claude API, the computer use and browser use tools cannot be defined in a message. They have to be declared in the request's `tools` array and then added by reference, which means the appended `role: "system"` message points at the already declared tool and does not carry a definition.

Since `tools` stays exactly as the first request sent it, she declares computer use and browser use from the start. The `inline-tools-2026-09-15` header covers changes by reference, so no second tool-change header is needed.